A tooling author writes a launcher that opens a local connection to a background service and then starts a sandboxed child on Linux. She asks whether the child can still use that connection if it inherits it.

Under Anthropic Sandbox Runtime (srt), the seccomp syscall filter does not stop it. The filter blocks the creation of Unix domain sockets through `socket(AF_UNIX, ...)`. It does not prevent operations on Unix socket file descriptors that are inherited from parent processes, or that are passed via `SCM_RIGHTS`.

The srt README lists this as a security limitation and states: "For most sandboxing scenarios, blocking socket creation is sufficient to prevent unauthorized IPC." IPC means inter-process communication. In her launcher, a Unix socket descriptor handed down to the child falls outside what the filter covers.